The difficult part of a cached Claude API conversation may be over after the first several turns, leaving only light follow-ups that call for shallower reasoning. The opposite order happens as well. In either direction, the right depth for Claude's adaptive thinking (its per-request choice of whether and how much to think) has changed partway through, and the feature meant for that situation is per-message effort.